An online game studio moderates chat with the Claude API from AKS pods using Entra Workload Identity. Production and staging live in two separate Microsoft Entra tenants. The engineer hopes one registration will cover both and is unsure how to tell Anthropic about the signing keys.

In Workload Identity Federation, the federation issuer is the record that registers a token issuer with Anthropic. Every federated Entra tenant requires an issuer record of its own, so the studio creates two. For keys, discovery mode is the right setting, because Entra publishes an OIDC discovery document at each tenant's issuer URL. The production record for v2.0 tokens looks like this:

```json
{
  "name": "azure-prod-tenant",
  "issuer_url": "https://login.microsoftonline.com/<TENANT_ID>/v2.0",
  "jwks": { "type": "discovery" },
  "max_jwt_lifetime_seconds": 7500
}
```

Staging gets a second record carrying its own tenant ID in `issuer_url`.